The later stages of the compromise response for an MCP tunnel in Claude Enterprise begin once the tunnel is archived and the tunnel stack is stopped. They run in this order:

1. An Owner removes the connectors that point at the tunnel domain.
2. You notify Anthropic and investigate.
3. You delete the stored credentials.
4. The Owner and the engineer who runs the stack set up a new tunnel.

"Owner" here means an Owner or a Primary Owner. These stages apply only to a tunnel that was archived.